A developer maintains a feature table for an internal analytics agent, with one row for each platform capability the app uses. She is adding running status notes between the agent's queries and has to fill in the data retention column for the new row.

The capability is progress updates, short notes that Claude writes between tool calls about what it found and what it does next. On Claude Platform, progress updates are eligible for zero data retention (ZDR), and restrictions apply to Covered Models. An accurate entry records both the eligibility and that qualification.

The rest of the row covers usage. The display setting is in beta and available only on the Messages API: set `thinking.display` to `"updates"`, send the `thinking-display-updates-2026-08-18` beta with each request, and use a supported model such as `claude-sonnet-5-5`.